**Three teams, three places where plugins live**

Devi administers desktops at a university. Physics keeps its plugins on GitHub, the library uses its own Git server, and the finance office publishes a JSON file on a web server. She wants all three on the Plugins page.

In Claude Desktop on 3P (third-party deployment), each entry of the managed-configuration key `allowedPluginMarketplaces` (since 1.17377.1) has a required `source` field:

- `github` needs `repo` in owner/repo form, which is case-insensitive. The in-app configuration window calls it "GitHub".
- `git` needs `url`, an HTTPS Git remote. The window calls it "Git URL".
- `url` needs `url`, the direct HTTPS address of a hosted `marketplace.json`. The window calls it "Marketplace URL".

```json
{
  "allowedPluginMarketplaces": [
    { "source": "github", "repo": "example-physics/plugins" },
    { "source": "git", "url": "https://git.example.edu/library/plugins.git" },
    { "source": "url", "url": "https://finance.example.edu/marketplace.json" }
  ]
}
```